Plaintext and redacted advisors behave differently for clients of Claude Managed Agents (beta), following the same result-variant split as the Messages API advisor tool. Claude Opus 4.8 is a plaintext advisor, so its guidance arrives as readable text. `claude-opus-5-6` returns redacted results, so every client surface shows only `[{"type": "redacted"}]` while the agent reads the complete advice server-side. Which kind a model is depends on that model's policy, and certain agent models can pair only with redacted-result advisors. Advisors are not available on Amazon Bedrock.